**Why reply mode is the odd setting in the Claude Tag API**

The Claude Tag API, in beta and offered only to Claude Enterprise organizations, has six settings for Slack channels and workspaces. One of them, `reply_mode` (**How Claude participates** in claude.ai), decides how Claude takes part in a channel. Its value is an object whose `type` is `automatic`, `mention_only`, `always_awake` or `thread`. It follows rules of its own.

First, the setting lives on channels alone. A workspace's JSON always shows `reply_mode` as `null`, and any value other than `null` sent to a workspace is refused with `400`. Not every channel can hold one either. Some channels can't store any reply mode, and a channel stored under an Enterprise Grid's ID can be among them. Such a channel keeps the mode that people choose in Slack, and it answers a non-`null` value with the same `400`.

Second, a stored mode can't be cleared. What `null` does depends on the target. Sent to a workspace, or to a channel with no stored mode, it changes nothing. Sent to a channel that has a stored mode, it returns `400`. The way back to Claude's default behavior is to store `automatic` explicitly:

```json
{"settings": {"reply_mode": {"type": "automatic"}}}
```

Third, the API is not the only writer. When a person chooses a mode in Slack or in claude.ai, that choice replaces the stored value. This holds even in Claude Tag read-only mode, so an integration that stored `mention_only` last week may read a different mode today.